**Since Anthropic approves the vendors, I figured an EDR sensor in Claude Cowork counts as part of Anthropic's service. Is that how the terms treat it?**

They treat it as separate. Endpoint detection and response (EDR) software that runs in the Claude Cowork virtual machine is a Third Party Feature under your organization's agreement with Anthropic, and it isn't part of Anthropic's Services. Your organization picks the security vendor, and your use of the software falls under your own agreement with that vendor. These terms apply to the EDR integration on Claude Desktop, which is in beta for Team and Enterprise plans.